**`stop_reason.type` on an idle event (Ruby SDK, Claude Managed Agents beta)**

`event.stop_reason.type`, read from a `:"session.status_idle"` event, decides whether a streaming loop should exit. The value `:requires_action` means the session is waiting on you, so the loop carries on, and each paused tool call is answered at its own event. Any other value ends the loop.

```ruby
stream.each do |event|
  case event.type
  in :"session.status_idle"
    break unless event.stop_reason.type == :requires_action
  else
    # handle messages and paused tool calls here
  end
end
```

`stream` is the result of `client.beta.sessions.events.stream_events(session.id)`.